# Worked example: sorting five payees with tax-season-organizer

This example applies the year-end 1099 rules of `tax-season-organizer`, a skill in Anthropic's small-business plugin, to an imaginary US business. All amounts are illustrative.

**A freelance designer, USD 2,100, paid through PayPal.** Services at or above USD 600 are flagged for 1099-NEC. The skill has Claude pull PayPal "Goods & Services" payments sent, along with Stripe transfers and payouts to external parties. PayPal issues its own 1099-K to contractors above the threshold, and the same caveat covers Stripe, so this payment is flagged separately for the accountant to decide whether a 1099-NEC is also needed.

**A landlord, USD 9,000 in rent.** Rent, attorney fees and prizes or awards of USD 600 or more are flagged for 1099-MISC.

**A consultant, USD 480.** The total falls in the USD 400–USD 599 band, which produces a near-threshold alert.

**"John Smith", USD 350, and "John A. Smith", USD 300.** Payments are summed per payee across sources, yet these two records are not combined automatically. They are marked as a likely duplicate for a person to review. If they prove to be one contractor, the total is USD 650.

**An IT firm with "Inc." in its name, USD 4,000.** Corporations, including an LLC taxed as a C or S corp, generally need no 1099-NEC. Because the skill treats that exemption as a judgment call, the firm is noted and left for accountant confirmation instead of being excluded.

Each flagged payee then gets one of three W-9 statuses: on file when an EIN or SSN is recorded in the ledger's vendor or contact record, missing when the W-9 must be collected before filing, or unknown when the available data cannot settle it.